If 30 of 200 support tickets need to move up to a higher tier, 15 percent have been escalated. That result is inside the target of under 20 percent but short of the 10 percent or less that best-in-class systems reach. For a team routing tickets with Claude, a smaller share often signals that the initial routing was more accurate. The metric being tracked is the escalation rate.